**What comes in the package**

Before adding a report-writing tool for his small architecture studio, Rashid wants to know exactly what it brings along and whether any part of it talks to an outside address. He keeps a simple inventory of every add-on the office uses.

The Claude marketplace page for the Research Report Writer plugin answers this under "What's included", where two components appear. The first is Pagespool for MarkItDown, a connector, meaning a link to an outside service; it connects to api.pagespool.com. The second is research-report, described as answering a research question with figures and quotes drawn from the text of the sources.

For his inventory, Rashid records one plugin with two parts: Pagespool for MarkItDown, noted with the address api.pagespool.com, and research-report, which has no address shown in its entry.